A `BetaRunnableTool` represents one tool in the Anthropic C# SDK's tool runner, the beta helper that automates Claude's tool-use loop. Its `Definition` carries the JSON schema, and its `Run` delegate is invoked when Claude calls the tool.

```csharp
var getWeatherTool = new BetaRunnableTool
{
    Name = "get_weather",
    Definition = new BetaTool
    {
        Name = "get_weather",
        Description = "Get the current weather in a given location.",
        InputSchema = new InputSchema
        {
            Properties = new Dictionary<string, JsonElement>
            {
                ["location"] = JsonSerializer.SerializeToElement(
                    new { type = "string", description = "The city and state, e.g. San Francisco, CA" }
                ),
            },
            Required = ["location"],
        },
    },
    Run = (toolUse, _) =>
    {
        var location = toolUse.Input["location"].GetString();
        return Task.FromResult<BetaToolResultBlockParamContent>(
            $"Weather in {location}: 20°C, sunny"
        );
    },
};
```